Version `20260120` is the earliest code execution tool version that supports having Claude call a developer's own tools from sandbox code, and that code execution tool has to be part of the same request. Anthropic's Building blocks workshop README, in the `anthropics/cwc-workshops` repository, states this condition for programmatic tool calling, a feature it lists as generally available on the Claude developer platform.